For work on PDF, Word (.docx), Excel (.xlsx), or PowerPoint (.pptx) files, the initial October 2025 beta of Agent Skills on the Claude Platform supplied prebuilt, Anthropic-managed Skills. A team whose need is its own domain expertise or organizational workflow takes the other route and packages that material as a Custom Skill. With either kind, the code execution tool has to be on. Custom Skills are uploaded with the Skills API, whose endpoints are under `/v1/skills`.